**`commit_sha` for repositories and for archives**

`commit_sha` in a marketplace validation report from the Claude Enterprise Plugins API names the commit that was validated. When the input is an archive downloaded from a Git host, the value is taken from the ZIP file's comment field, provided the host recorded a commit there, and it is not verified. The neighboring field `ref` holds the name of the branch read. It is `null` in three cases: an archive, a request by commit SHA, or a default-branch read with no branch named.